**Q: Do I have to hardcode my GCP project when I construct `AnthropicGoogleCloud` in TypeScript? I'd like to keep it out of the source.**

No. In `@anthropic-ai/google-cloud-sdk`, the SDK for Claude Models on Google Cloud (Anthropic managed), the `project` option holds the GCP project id, and the client uses it to derive the base URL for requests. You can leave the option out and set the environment variable `ANTHROPIC_GOOGLE_CLOUD_PROJECT`.

There is also a fallback. If you set neither the option nor the variable, and you give no `baseURL`, the client resolves the project lazily from your Google credentials, at or before the first request. In that lazy case you can await `client.ready` to surface a misconfiguration early.